When a repository has no base branch or shared history and the Claude Code session is non-interactive, the review is refused as of release 2.1.277. For the situation where nothing is available to review, the same release made the messages state which case applies and offer a command for reviewing the latest commit. The first commit of a new repository gets a full review. All of these behaviors belong to the `/ultrareview` command.